The two-person IT team at a planetarium prefers to decide by hand exactly which signing keys Anthropic accepts for its show-narration drafter, instead of having keys fetched from a server.

Claude Platform's Workload Identity Federation lets the drafter exchange a JWT from its identity provider for a short-lived Claude API token, and the `inline` key mode gives this control. The team sets the issuer's `jwks` field to `{ "type": "inline", "keys": [...] }`, listing the public keys as JWK objects, and Anthropic makes no outbound request.

Three situations call for `inline`: air-gapped environments, self-managed Kubernetes clusters whose issuer URL is cluster-internal, and a wish for explicit control over key rotation. The cost is that nothing refreshes automatically. When the provider rotates its signing keys, all token exchanges fail signature verification until the issuer configuration carries the new key set (JWKS).